**How to take part in the MCP Financial Services Interest Group**

The Financial Services Interest Group (FSIG) is a community group of the Model Context Protocol (MCP) project. It brings together participants from regulated financial institutions to identify shared MCP adoption and interoperability problems. Getting involved takes a few steps.

1. **Join the channel.** Membership is open to anyone. Go to the MCP Contributors Discord (https://discord.gg/modelcontextprotocol) and join `#financial-services-ig`.

2. **Skip the permission request.** You do not need anyone's approval to attend a call or to contribute, because FSIG calls are open.

3. **Find the next meeting.** Calendar entries appear at least seven days before a meeting. The initial schedule is one meeting a month, lasting up to 60 minutes. That rhythm can change: the Facilitators, who lead the group, may reconsider it if recurring topics, sustained interest or the number of proposed agenda items justify meeting more often.

4. **Suggest a topic.** Ahead of every meeting, the Facilitators invite agenda suggestions in a thread in `#financial-services-ig`. Reply there with a topic or a question; anyone may do so. If you have taken part in the MCP Security IG or Authorization IG (IG stands for Interest Group), the routine will be familiar, since FSIG's Discord-first agenda workflow follows their approaches.

5. **Attend under the community rules.** Meetings are open to all, and both the MCP Code of Conduct and the MCP Antitrust Policy apply. Under the Antitrust Policy, competitively sensitive or non-public business information, such as pricing, costs, margins, customer lists, market segmentation and competitive strategy, is out of scope for the group.